`main()` sets up the Streamlit chat interface in the Python example of Anthropic's Claude customer support agent. It is defined in `app.py`, which begins with three imports: Streamlit under the alias `st`, the `ChatBot` class from `chatbot`, and `TASK_SPECIFIC_INSTRUCTIONS` from `config`.

```python
import streamlit as st
from chatbot import ChatBot
from config import TASK_SPECIFIC_INSTRUCTIONS
```

The file ends by calling the function:

```python
if __name__ == "__main__":
    main()
```

Launch the program with `streamlit run app.py`.